A product lead at a small startup wonders whether feature requests filed on GitHub could be turned into working software by an agent that runs on its own. She would like to read a real example instead of a slide deck. Anthropic's GitHub repository anthropics/riv2025-long-horizon-coding-agent-demo contains one, called the Long-Horizon Coding Agent Demo. It is an autonomous agent system whose input is GitHub issues and whose output is full-stack applications. Two technologies carry it: AWS Bedrock AgentCore, which a GitHub workflow invokes to run the agent, and the Claude Agent SDK. The repository was made for the AWS re:Invent 2025 demo and is now archived, so she can study it as a reference for how issues, AgentCore and the Claude Agent SDK fit together, knowing that it is no longer maintained.